`renderTarget` is the size of the virtual camera frame in Zoom Apps SDK camera mode, the Layers API mode that overlays graphics on a user's own camera feed. Its default is 1280x720. The Zoom plugin's example, in Anthropic's knowledge-work-plugins repository, takes the value from `config`, the result of `zoomSdk.config()`, and falls back to the default dimensions when no value is present.

```javascript
// config is the result of await zoomSdk.config({...})
const rtWidth = config.media?.renderTarget?.width || 1280;
const rtHeight = config.media?.renderTarget?.height || 720;
```